The review window is the part of the Model Context Protocol (MCP) release cycle when Core Maintainers review Specification Enhancement Proposals (SEPs) with the status `in-review`. It runs from 6 months before release until the soft freeze date. Release managers publish the agenda and the proposal links 2 weeks before each meeting. They also order the SEP review queue, first by roadmap alignment and then by the date each proposal became ready for review.